Limiting Claude's Microsoft 365 connector to certain groups of work or school account holders is supported. One route is a Microsoft Conditional Access policy scoped to specific security groups. The other also helps tenants where users may consent to apps themselves, because it reserves approval of the Claude applications' permissions for an administrator and admits only assigned people. That second route is setting Assignment required on both Claude applications in Microsoft Entra.